`created_by` on a memory version names who made the change, in the beta Claude Managed Agents memory store API on Amazon Bedrock. A `session_actor` is an agent writing through a memory tool. A `person_actor` is a person who signed in through an identity provider, identified by `issuer` and `subject`. A `role_actor` is an IAM role with `arn` and `role_id`. The author can also be an IAM user, or a `root_user_actor`, the root user of an AWS account, with `arn`. Redacting the version leaves `created_by` unchanged.